**What id goes in `enabledPlugins` for a `--plugin-dir` plugin? It has no marketplace to put after the `@`.**

Use `inline`. For a Claude Code plugin loaded with `--plugin-dir`, the id is the manifest name followed by `@inline`. A plugin whose manifest says `"name": "hello-plugin"` therefore has the id `hello-plugin@inline`, and you disable it like this:

```json
{
  "enabledPlugins": {"hello-plugin@inline": false}
}
```

Any settings file can hold the entry. Setting it to `false` keeps that session-only plugin from loading, so it no longer takes the place of a marketplace or skills-directory plugin with the same manifest name.